**Q: I've copied the domain and token for my MCP tunnel from the Console. I assume I just paste both into the chat so Claude can wire things up?**

Only the domain goes into the chat. The token is a secret that authenticates the outbound tunnel connection, so the mcp-tunnels plugin's `/create-docker-mcp-tunnel` command tells Claude to ask for the Domain alone and to keep the token out of the transcript.

You supply the token yourself in one of two ways. The first is to paste it into the `.env` file that Claude creates in the deployment directory. The second is to export it in the shell that will run Docker Compose:

```bash
export TUNNEL_TOKEN='eyJ...'
```